Kwame is testing a study-helper app. He saves a note through the Claude API, gets a 200 response, and finds that the text he just sent has come back as `null`. He suspects the save failed.

Nothing failed. On the Claude API's memory endpoints (beta), where a memory is a text document in a memory store, the optional `view` query parameter decides whether a returned `memory` or `memory_version` carries its `content`. With `"basic"`, `content` is `null`; with `"full"`, it is populated. Retrieve operations default to `full`, while list, create and update operations default to `basic`. To see the text echoed on creation, Kwame adds `view=full`:

```bash
curl "https://api.anthropic.com/v1/memory_stores/$MEMORY_STORE_ID/memories?view=full" \
    -H 'Content-Type: application/json' \
    -H 'anthropic-version: 2026-10-21' \
    -H 'anthropic-beta: agent-memory-2026-07-22' \
    -H "Authorization: Bearer $ANTHROPIC_API_KEY" \
    -d '{"path": "/biology/cells.md", "content": "Mitochondria make ATP."}'
```